**Resumable Messages and the `succeeded` label**

Resumable Messages, when used with requests in a Claude Message Batch, adds a case to handle: a result of type `succeeded` can be a paused turn instead of a completed one. Code that reads such results from the Message Batches API should check each for a pause. Any paused turn should be resumed promptly, because the resumption token used to continue it can expire soon after the batch ends.